Monitoring virtual data room (VDR) uploads and posting checklist status is scheduled work in the corporate-legal plugin of Anthropic's Claude for Legal, carried out by the dataroom-watcher agent. Three other jobs go to skills that have no slash command. Detecting Luminance or Kira and running QA on bulk-tool output belongs to ai-tool-handoff. Gathering diligence findings into a deal briefing is deal-team-summary. House-format minutes for a board or committee are drafted by board-minutes.